Four core entries belong to the defined set of destinations that a self-hosted Claude Managed Agents server connects to. Two are the inference provider, which answers model calls, and the server's database. The other two are conditional. The server contacts the services that issue its credential for model calls if it obtains that credential from a service. It contacts a cloud provider's model-listing service if the inference provider lists its models on a separate service. Further destinations in the set depend on what you allow, list, or configure.